What should hand-written Claude API loop code send when the newest response says nothing about a code execution sandbox, though an earlier response did? It should send the same ID as before. For example, if the first response carried a container and the second did not, the third request still passes the ID from the first. Otherwise a resumed turn runs in a new container and loses files written before the pause. The value to retain across such gaps is the last `container.id` received, sent in the `container` parameter.